**Q: Max number of CAs on one Claude Enterprise MCP tunnel?**

Two. An MCP tunnel in Claude Enterprise holds at most two certificate authorities (CAs). That limit belongs to the tunnel itself, so running the tunnel stack on more clusters or hosts doesn't raise it.

Plan around the limit when the tunnel has several installs, meaning separate deployments of the stack. Each install with a setup token adds a CA, while an added Docker Compose host uses the first host's server certificate and CA. A CA replacement also needs room under the same cap. For multi-cluster deployments, sharing your own CA between the clusters preserves that room.